**Added one "search" tool, expected both behaviors**

*Our helpdesk agent on Claude Platform must look up public outage reports, and it must also locate the right one of our many ticketing functions. One search tool handles both, I assume?*

Those are two separate needs, and each has its own tool, because the two tools look for different things.

For the outage reports, use the web search tool. It searches the web and cites the results.

For the ticketing functions, use the tool search tool. What it discovers is tools, and it loads them on demand.

Ask what you want found. Information out on the web points to web search, while a tool for Claude to use points to tool search.